**Q: Can I stop my Code sessions from sharing website logins in the Claude Desktop 3P built-in browser? What are the choices?**

Yes. Open the **Browser** pane's menu in Claude Desktop on third-party (3P) and change **Keep cookies** from **Shared**, the value under which Code sessions use the same sign-ins and cookies as tasks. Two other values exist:

* **Per session**: each Code session keeps its own sign-ins and cookies.
* **Until quit**: the app clears the sign-ins and cookies of Code sessions when it quits.

**Shared** is the default in version 20.10192.0 or later. **Until quit** is the default in a HIPAA-ready organization on the Enterprise Admin Console, and for every user before Claude Desktop 20.10192.0.